**I saw "Effortless Evaluations" on the Loopio plugin page. I assumed that means it grades how good Claude's answers are. Is that right?**

No, the phrase refers to finding content. In Loopio's Claude Marketplace listing, "Effortless Evaluations" is the name for the plugin's ability to let a team locate approved answers from within Claude, drawing on material the team already trusts. The listing describes it as getting knowledge into your team's hands: "Easily find approved answers using content your team already trusts." Loopio is an AI-powered RFP and proposal response platform, and its plugin includes a `search_library_entries` tool for the Loopio content Library. Using the plugin requires an active Loopio subscription.